**Q: If a server is in both `disabledMcpServers` and `enabledMcpServers`, which one wins in Claude Code?**

Neither list overrides the other, because Claude Code consults exactly one of them for each Model Context Protocol (MCP) server. The two lists in `~/.claude.json` cover disjoint sets: `enabledMcpServers` is the opt-in list for built-in servers that default to off, and `disabledMcpServers` is the opt-out list for regular servers and built-in servers that default to on.

An entry in the wrong list is ignored. Adding a regular server to `enabledMcpServers` does nothing, and adding a default-off built-in server such as `computer-use` to `disabledMcpServers` does nothing either.